Don't count on a second chance after replying. If your AI security server, the service that returns verdicts for Inference hooks in a Claude Enterprise organization, responds with an error status or a broken body, Anthropic doesn't repeat the exchange, because a response of any kind ends it. Only a connection attempt that fails leads to another try, made once, after a 100ms delay, with the original `webhook-id` and the original signature. That is the whole of the connection-failure retry.